Before his first remote session, Liam, a backend developer, wrote himself a checklist: log in to the cloud VM in a terminal, then authenticate Claude Code there by hand, then open Claude Desktop. He wonders whether the middle step is his job.

In a Claude Desktop SSH session, which runs Claude Code on a remote machine, Desktop signs Claude Code in on that machine for the person who uses Desktop. The exception is an organization that runs Desktop on a third-party provider. Liam's company uses Claude accounts, so Desktop handles the sign-in for him.

Administrators should count this sign-in when they review what Desktop does on a remote machine. With a Claude account, they should plan for each sign-in to last up to 30 days.